Two ID prefixes show up in the Claude API's example response for listing an RBAC Group's members. An ID beginning with `user_`, such as `user_01WxYzAbCdEfGhJkMnPqRsTu`, is the value of `user_id`. One beginning with `rbac_group_`, such as `rbac_group_012rppKaSVsmTo6NqRDXQXNF`, is the value of `rbac_group_id`. The object holding both carries `"rbac_group_member"` in its `type` field. This example comes from the beta List RBAC Group Members endpoint, which only Claude Enterprise organizations can call.